**Progressive loading of Skills**

Skills on the Claude Platform load progressively. At startup, only each Skill's name and description enter Claude's context. The full Skill, the folder of instructions built around `SKILL.md`, loads into context later, and only when the agent decides that the Skill is relevant to the task. Because unused Skills contribute just a name and a description, the context stays lean even when many Skills are available.